**In-place upgrade from Windows 10 to Windows 11**

An in-place upgrade from Windows 10 to Windows 11 affects where MSIX-installed Claude Desktop on third-party (3P) finds its data. After the upgrade, the app uses `%LOCALAPPDATA%\Claude-3p\` and doesn't read `Local\Claude-3p\` under `%LOCALAPPDATA%\Packages\Claude_pzs8sxrjxfjjc\LocalCache\`. Data from before the upgrade can still be in that folder, so the user's earlier chats, tasks, and settings can be missing from the app. Back up each user's data before upgrading a Windows 10 device in place.